**Some operations in my MCP server can't be interrupted once they start. Am I violating the spec if I disregard a cancellation for those?**

No. Version 2026-07-28 of the Model Context Protocol (MCP) specification names three situations in which a server MAY ignore a cancellation notification (`notifications/cancelled`): the referenced request is unknown, processing has already completed, or the request cannot be cancelled. Your uninterruptible operations fall under the third case.

Outside those situations, the normal expectation applies. A server that receives the notification SHOULD stop processing the request, free its associated resources, and refrain from sending a response for it.